**`thinking_mismatch_allowed` entries are a lower bound**

`thinking_mismatch_allowed` entries in the beta Messages API's `input_transformations` array (header `anthropic-beta: thinking-binding-controls-2026-08-01`) list thinking blocks that failed the prefix check but reached the model because the check was not enforced. Under enforcement, such a block would have been removed or the request rejected; the related setting is `thinking.block_binding.prefix_mismatch_behavior`. The list can understate the effect. Each block is checked individually here, while an actual removal also takes the rest of that turn's consecutive thinking blocks.